**Artifact Management in doc-coauthoring**

Artifact Management is a set of four rules in Anthropic's doc-coauthoring skill for handling the artifact, the working document that Claude and the user build together. Claude uses `create_file` for drafting full sections and `str_replace` for all edits. It provides the artifact link after every change. It never uses artifacts for brainstorming lists, which the skill treats as just conversation.